**Can I list Artifacts for just one team's org or a few people?**

*We have lots of child organizations and I only care about a couple of them, or sometimes specific owners. Do I have to pull everything and filter locally?*

No, the endpoint filters for you. `GET /v1/compliance/apps/code/artifacts` in the Claude Compliance API accepts two array parameters:

- `organization_ids[]` takes up to 500 IDs, in either `org_...` form or as organization UUIDs. Get them from `GET /v1/compliance/organizations`.
- `user_ids[]` takes up to 200 owner user IDs. Get them from `GET /v1/compliance/organizations/{org_uuid}/users`.

```bash
curl -G https://api.anthropic.com/v1/compliance/apps/code/artifacts \
    --data-urlencode 'user_ids[]=user_01WxYzAbCdEfGhJkMnPqRsTu' \
    -H 'anthropic-version: 2026-10-21' \
    -H "Authorization: Bearer $ANTHROPIC_COMPLIANCE_API_KEY"
```

Both parameters are optional.